**Briefing: preparing an MCP server for remote deployment**

This briefing collects what the mcp-builder skill's best practices reference, published in Anthropic's anthropics/skills GitHub repository, recommends for an MCP server that will run as a cloud service or be integrated with web applications.

*Transport.* Streamable HTTP is the recommended channel for remote servers, web services and any scenario with multiple clients. Communication runs in both directions over HTTP, several clients can be connected simultaneously, the server can be deployed as a web service, and it can send notifications to its clients. Teams considering SSE should note that the reference advises avoiding it, since streamable HTTP has replaced it and SSE is deprecated.

*Authentication.* The reference covers two mechanisms. For OAuth, it says to use secure OAuth 2.1 with certificates from recognized authorities. Access tokens are validated before a request is processed, and the server accepts only tokens specifically intended for it. For API keys, the place to store them is environment variables, never code. Keys are validated when the server starts up, and a failed authentication should produce a clear error message.

*Listing tools.* Any tool that lists resources should return them in pages, using `offset` or cursor-based pagination. It always respects the `limit` parameter and defaults to a reasonable size, typically 20-50 items. Each response reports `has_more`, `total_count`, and either `next_offset` or `next_cursor`. Loading the complete result set into memory is ruled out, and the reference calls this especially important for large datasets.